When the Claude API declines a message in a wilderness-survival coaching app, the chat stalls and the hiker retypes the question by hand. The developer wants to control the recovery in the app's own backend.

Claude Platform supports writing this retry yourself: detect the refusal (the declined response) in your code, send the request to a second model, and keep the conversation on that second model for later turns.

If the original request used fast mode (`speed: "fast"`), delete `speed` so that the retry runs at standard speed. Keep it only where you have fast mode on the second model, along with any beta that it needs. On Claude Models on Google Cloud (Google managed), don't send the `fast-mode-2026-02-01` beta, because a standard-speed request with it returns a 400 error. On Microsoft Foundry, name a deployment of a different model, without `-fast`.